**Five misconceptions about Claude Platform user profiles**

Teams that serve outside customers through the Claude API often arrive with wrong assumptions about user profiles, the records that let Anthropic distinguish one end customer's requests from the rest of an organization's traffic.

**"We must hand over names and emails."** Neither creating nor using a profile requires identifying information. All fields are optional, and `POST /v1/user_profiles` accepts a body of `{}`. With `access_type` omitted, the result is an `application` profile, the type meant for end customers who use your product.

**"The profile stores the customer's chats."** It doesn't contain conversation content. A profile consists of the details you send about the end customer, plus whatever program status or enforcement status Anthropic sets on it.

**"Adding profiles changes our invoice."** Profiles by themselves alter neither billing nor pricing. They gain a billing role if you use Linked billing, where the profile also identifies the customer to bill.

**"Our internal tools need profiles too."** Your own usage needs none. The feature is for those who offer Claude in a product or service to people outside their company, a group that includes gateways, routers, and resellers.

**"When a customer is approved for an Anthropic program, our platform is approved."** Approval for a program such as the Cyber Verification Program belongs to the end customer who received it. It is not your platform's approval.